The Raw Data Pipe of the Zoom Video SDK for Windows delivers YUV420 frames that the app must render itself. In the partner-built Zoom plugin's reference (anthropics/knowledge-work-plugins), the app subclasses `IZoomVideoSDKRawDataPipeDelegate`, overrides `onRawDataFrameReceived`, and subscribes its renderer to the user's video pipe at 720P:

```cpp
class MyRenderer : public IZoomVideoSDKRawDataPipeDelegate {
    void onRawDataFrameReceived(YUVRawDataI420* data) override {
        // Convert YUV to RGB, then render with GDI/DirectX/OpenGL
    }
};

IZoomVideoSDKRawDataPipe* pipe = user->GetVideoPipe();
pipe->subscribe(ZoomVideoSDKResolution_720P, myRenderer);
```